**Who checks a user's answers before an MCP server receives them?**

Between the moment a user fills in a form and the moment the answers reach the server, the Model Context Protocol (MCP) client checks them. It compares the response with the structure that the server described in its request, such as field types and required fields. A travel server that lists `confirmBooking` as a required boolean has the user's reply validated against that rule by the client. The description being checked is the `requestedSchema` of a form mode elicitation request, in MCP protocol version `2026-07-28`.